Reducing days sales outstanding, speeding up cash flow and improving working capital are the aims that one Claude Marketplace listing ties to its invoice-to-cash capability. The route it describes runs through streamlining dispute resolution, credit and risk management, cash application and collections. The listing, which heads this item "Optimize invoice-to-cash operations," is that of BlackLine Systems.